**Q: 400 error, Claude Sonnet 5.5, OpenAI SDK, thinking type set to adaptive. Typo or wrong model?**

Neither. The cause is the endpoint. `"adaptive"` is a real thinking `type`, and it selects adaptive thinking, in which Claude determines whether and how much to think. Claude Sonnet 5.5 accepts it on the Messages API. Claude's OpenAI SDK compatibility endpoint, however, rejects `"adaptive"` with a 400 error.

You have two ways forward. If you stay on the OpenAI SDK, remove `"adaptive"` and check the OpenAI SDK compatibility documentation, which lists the values that work there. If you want to set the value explicitly, send the request through the Messages API, where this field is valid for Claude Sonnet 5.5:

```json
"thinking": {"type": "adaptive"}
```